# Audit Checklist for Claude Code Hooks Delivered from the Enterprise Admin Console

This checklist reviews hook coverage across an organization's computers for a chosen period. It relies on the organization's own OpenTelemetry collector, because `/status` in Claude Code covers a single computer.

**Collection is configured**
* **OTLP endpoint** is filled in on the console's **Telemetry & updates** page.
* The JSON on the **Claude Code** page has `"env": {"OTEL_RESOURCE_INCLUDE_HOST": "1"}` beside `hooks`, which adds the computer's name to the data. Anthropic doesn't receive that name from Claude Code.

**Sessions that lack the hook are explained**
* Each `session.id` with a `managed_settings_resolved` event whose `managed_settings.trigger` is `startup`, and with no `hook_registered` event for the hook, is listed.
* The list is grouped by `service.version`. Versions before 2.1.336 ignore console hooks and send no `host.name`, so `enduser.id` or `process.owner` identifies them.
* For sessions on 2.1.336 or later, someone has checked whether the computer accepts the organization's commands, which is one possible cause.

**Execution is measured**
* `hook_execution_complete` events are filtered by the hook's `hook_event`. Their `hook_name`, such as `PreToolUse:Write`, shows the event and tool.
* `num_success`, `num_blocking`, and `num_non_blocking_error` are converted from text to numbers and totaled for each `host.name`.

**Silent sessions are accounted for**
* The collector's computers are compared with the organization's own list of computers, since a session that sends nothing leaves no record.
* The report states that a signed-out developer's sessions are absent from the collector and run without the console's hooks, even on a computer that the collector lists.